A sailing app has Claude turn marine forecasts into short briefings for skippers. After a test run, all the briefings read well, yet several result rows show `latency_s` as `0.0`, `cost_usd` as `$0.00` and nothing at all under `usage`. The developer wonders whether those calls were just very fast and very cheap.

Almost certainly they were not measured. In an eval of a Claude app, the runner is the script that sends each input through the app and records the results. Values like these usually trace to one of three faults in it: a field name that does not match, a lookup that failed silently, or a default value that covered up an exception. A zero in a column that should never be zero is a runner bug and does not count as a result. The developer checks field names, lookups and defaults, repairs the runner, and reruns.